**Using a program without reading it**

Claude does not have to bring a script's full contents into its context window in order to use it. When an Agent Skill bundles something like `validate_boxes.py`, Claude can run it through bash and spend tokens on nothing but what it prints, such as "OK" or a list of conflicts.

```bash
python scripts/validate_boxes.py fields.json
```

What enables this is the code execution environment for Skills, with its filesystem access, bash commands and code execution capabilities.